**Q: With no data for a spread, quote-build just puts ±15% around the machine hours, right? That's what I've always done by hand.**

A: No. The quote-build skill in the Claude for Manufacturing plugin rules that out: "A range never comes from a percentage band nobody measured." It describes an unsourced "±15%" as "an invented number with a plus-minus sign." Low and high bounds must come from something that can be named, such as recorded actuals, the two geometry paths bounding each other, the cutting data's own spread or stated assumptions. A routing with no recorded actuals gets a single point, printed as "no spread available". The 15% figure does appear elsewhere in the skill, as the default threshold for flagging variance between hour sources, which is a separate matter from the range.